**Does a confirmation mean that everything is already deleted?**

Not yet. When the Claude Tag API (beta, Claude Enterprise organizations only) confirms that a Slack channel was removed, just two things have disappeared immediately: the channel's settings and its Bundle attachments. Deleting the rest continues in the background after the response arrives. The Bundles that were attached remain, along with what they contain. This split timing is how the Remove Slack Channel endpoint works.